A small business can lose the person it wanted to hire simply because that person left something off a resume. One example of the mistake reads "Candidate 23: no EPA cert listed. Declined." The better handling labels the candidate "cannot assess", notes that 608 is not mentioned while everything else scores well, and drafts a two-line question. Both examples come from Anthropic's hiring-screener skill in the small-business plugin, which directs Claude to ask about missing facts because weak resume writing does not mean weak job performance.